Zero data retention (ZDR) eligibility for Claude structured outputs is "qualified", and restrictions apply to Covered Models. Prompts and Claude's outputs are not stored. The JSON schema alone is cached, for up to 24 hours since it was last used. Strict tool use, enabled with `strict: true` on a tool, falls under these terms as well because it uses the same grammar pipeline.